**`tunnel.tokenVersion` and token rotation in MCP Tunnels**

`tunnel.tokenVersion` is the Helm value you increment to rotate the tunnel token of MCP Tunnels (private beta). After raising it in the values file, generate a fresh Tunnels API token and pass it to the upgrade:

```shell
read -rs API_TOKEN && export API_TOKEN

helm upgrade mcp-tunnel \
oci://us-docker.pkg.dev/anthropic-public-registry/charts/mcp-tunnel \
--version 0.1.0 \
-n mcp-tunnel \
-f values.yaml \
--set api.token="$API_TOKEN"
```

When the upgrade has completed, revoke the API token you just used.